Kwame's booking widget appears inside an AI host application, served by his Model Context Protocol (MCP) server. When a user picks a time slot, the widget must tell the host, and the host must send information back. He has started sketching his own message format for this.

MCP Apps makes a private format unnecessary. It is the optional MCP extension for server-delivered interactive interfaces, and as designed in SEP-1865 (created 2025-11-21), the UI runs in an iframe and communicates with the host in both directions using MCP's standard JSON-RPC base protocol.

The proposal chose JSON-RPC over a custom protocol because it reuses existing MCP infrastructure, such as type definitions and SDKs, and offers capabilities like timeouts and errors. Kwame should send JSON-RPC messages from his widget and check the current MCP specification, since SEP-1865 is kept only as a historical record.